**Signed the Anthropic Rust SDK CLA. Later learn something I stated in it isn't accurate. Obligations?**

Tell Anthropic. Section 8 (Notification) of the Individual Contributor License Agreement (CLA) v2.2 for the Anthropic SDK for Rust has you agree to notify Anthropic, PBC of any facts or circumstances you become aware of that would make your representations inaccurate "in any respect." The representations are the statements you make elsewhere in the agreement, such as being legally entitled to grant the license (section 4) and each Contribution being your original creation (section 5). Discovering that part of a submitted patch was written by someone else is one case that would call for notice.